**Comparison: Risks and Deliverables in Multi-Platform Zoom Video SDK Work**

"Native Video SDK Multi-Platform Delivery" is a use-case guide inside the Zoom plugin, the partner-built Claude plugin in Anthropic's knowledge-work-plugins GitHub repository. It aims at one product experience across Android, iOS, macOS, and Unity, with token auth, session behavior, and upgrade policies kept aligned. The guide contains two lists of four items each, and they serve different purposes.

| | Failure modes | Output checklist |
|---|---|---|
| Purpose | Problems to plan for in advance | Deliverables to produce |
| Contents | Wrapper/native feature mismatch (especially Unity); event naming drift across SDK versions; token claim changes that break only one platform; permission or regression differences per OS release | Shared auth/token contract spec; platform-specific session lifecycle docs; upgrade runbook with rollback plan; known incompatibility matrix |

The failure modes each trace to a different origin. One lies in the gap between a wrapper and the native features, and Unity is the only platform that the list singles out by name. A second comes from SDK versions, a third from token claims, and a fourth from operating system releases.

Tokens appear on both sides of the table. A change to token claims can break a single platform, and the checklist asks for an auth/token contract spec that is shared. The same subject opens the guide's delivery model: its first recommended step is to standardize the backend token service contract, covering `sessionName`, `userName`, and role/claims.